**Telling developers who a gateway is for at sign-in**

An administrator can greet developers at the Claude apps gateway's sign-in with a short message, such as who may use the gateway and where to ask for access. The limit is 500 characters, and the message is visible to anyone who can reach the gateway, since it shows before authentication. All replicas need Claude Code v2.1.319 or newer, as does the developer's machine for terminal display. The text goes in the optional top-level `login_notice` key of `gateway.yaml`:

```yaml
login_notice: This gateway is for Example Corp staff. For access questions, email it-help@example.com.
```